A 400 response from Amazon Bedrock after adding end-customer attribution to Claude requests can mean that the model or endpoint doesn't take a user profile ID, so send the ID only where it is supported. Placement differs from the Claude API too. There the ID travels in the `anthropic-user-profile-id` header, whereas Bedrock expects it at the top level of the body, in a field named `user_profile_id`.